At a ski resort, an agent gathers lift and snow data and posts morning updates. A payment problem halts its turn. Oddly, data collection continues, but one posting step that normally passes is now denied.

The session runs on Claude Managed Agents (beta) with async tools, in which scripts started by the agent make the tool calls. A `billing_error` is a stop that doesn't shut those scripts down on the primary thread. They can still make new calls, and the next message from the developer leaves them open.

The denial has a separate explanation: the `auto` permission policy can deny a call because of the `billing_error`. So "new calls can run" doesn't promise that every call goes through. The developer should treat a denial after this error as possibly caused by it, and interrupt the agent if the remaining scripts should end.